**A conversation about hiding cost figures on Claude Platform on AWS**

*Mira:* I denied `ListAccountCost` and `ListAccountUsage` for the contractor role, so contractors can't see what the organization spends. Correct?

*Tomas:* You closed the API path. `ListAccountCost` authorizes `GET /v1/organizations/analytics/cost`, and `ListAccountUsage` authorizes `GET /v1/organizations/analytics/usage`. Those are the Usage and Cost Analytics API routes. Both actions are account-scoped, so write them with `Resource: "*"`, because a workspace ARN has no effect on them. Does the role have `aws-external-anthropic:AssumeConsole`?

*Mira:* Yes, they wanted to sign in to the Claude Console from the Claude Platform on AWS service page in the AWS Console.

*Tomas:* Then they can still see it. Some Claude Console pages bypass IAM action checks. On those pages a principal sees the whole organization's usage, cost, and rate limits, whatever its IAM policies allow.

*Mira:* They only have the Developer role in the Claude Console.

*Tomas:* That visibility comes with either role, Developer or Admin. Admin adds more: request metadata on the **Logs** page, and the ability to change settings that sit outside IAM, such as spend limits for the organization and for each workspace.

*Mira:* Could I restrict `AssumeConsole` to their workspace ARN?

*Tomas:* No. It maps to no route and binds to no workspace ARN, so a statement granting it needs `Resource: "*"`. The session it opens through the AWS Console federation flow spans the organization rather than one workspace. It should go only to principals who may see and act on the whole organization, so remove it from the contractor role.